How should an error handler tell one `403` from another? A developer at an event ticketing company asks this while writing a command-line helper that wraps the `ant` CLI and an SDK to change Claude's Slack settings. His current code searches the message text for keywords.

The Claude Tag API, a beta for Claude Enterprise organizations only, returns errors in the standard Claude API error shape. Where one HTTP status has several causes, the response can hold `error.details.error_code`, which identifies the cause. For instance, `api_key_scope_missing` is a `403` that means the key lacks the scope the endpoint requires. The field isn't always present, so his handler should read the code when there is one and otherwise go by the status. An unlisted code is also handled by its status.

Because he calls the API through an SDK and the `ant` CLI, his first troubleshooting step is to install the latest version of each.